Staff at a bike-share company are tired of clicking Approve. Their ticket-answering agent on Claude Managed Agents (beta) pauses whenever it saves a draft or opens a help article, because the developer set `always_ask` on both tools for fear of malicious tickets.

With a narrow setup, that approval is unnecessary. When `web_fetch` is limited by `allowed_domains` to the help center, a ticket that steers the agent into using `write` or `web_fetch` can achieve only two things: changing files in the sandbox, or opening help center pages. Both tools can therefore use `auto`, the permission policy under which the server allows a call, denies it, or pauses for approval.

The Python `configs` entries for `agent_toolset_20260401` look like this:

```python
configs = [
    {"name": "write", "enabled": True, "permission_policy": {"type": "auto"}},
    {
        "name": "web_fetch",
        "enabled": True,
        "allowed_domains": ["help.example.com"],
        "permission_policy": {"type": "auto"},
    },
]
```

The reasoning depends on the domain list, so keep it set.